The Bird plugin in the Claude marketplace includes a group of audience tools whose names begin with `audiences_`. Five concern the audience itself: `audiences_create`, `audiences_get`, `audiences_list`, `audiences_update` and `audiences_delete`. Four concern the contacts in an audience: `audiences_add_contacts`, `audiences_list_contacts`, `audiences_remove_contact` and `audiences_remove_contacts`. The last two are separate tools, one named in the singular and one in the plural.